**Porting notes: compaction pause handling across the Claude SDKs**

Teams that move a threshold compaction handler from one SDK language to another meet a few differences in naming and in how emptiness is represented. Threshold compaction is a beta Messages API feature (header `compact-2026-01-12`, edit type `compact_20260112`). Its `pause_after_compaction` option stops the API after the summarization step and returns a `compaction` block, the content block that holds the summary.

The pause happens even when no summary was written, and each language signals the missing text in its own way. Elsewhere the value is `null`.

| Language | Empty summary value |
| --- | --- |
| Python | `None` |
| Ruby | `nil` |
| Java | `Optional.empty()` |
| Go | `""` |

The field is `content`, capitalized as `Content` in C# and Go. A Go port therefore has to compare `Content` against the empty string. Whatever the language, an empty value means that nothing has replaced the history, so continue with the original messages intact.

One cause of an empty block is that safeguards blocked the summary. The API pauses in that case as well, but the stop reason is `refusal`. The policy category, when there is one, appears in `stop_details`, which Java and PHP spell `stopDetails` and which C# and Go spell `StopDetails`.

A handler that branches only on the stop reason `compaction` never sees such a pause, and a faithful port carries the gap into the new language. Detect pauses by searching the response content for a `compaction` block.

On the request side, the custom summarization prompt `instructions` becomes `Instructions` in C# and Go. Its meaning is the same everywhere: the supplied text takes the place of the default prompt entirely.